**Q: Complete newcomer here. Will Anthropic's AI Fluency course tell me how these chatbots work underneath, or only how to use them?**

You get both. One of the learning outcomes of "AI Fluency: Framework and foundations" on Claude Academy is that you can describe how generative AI and large language models work, including their key capabilities and their limitations. That material sits alongside the practical skills of the 4D framework: Delegation, Description, Discernment, and Diligence. Being new shouldn't put you off, since the course's goal is to be accessible and useful at any stage of AI expertise.